`workflow_run.status_idle` and `workflow_run.status_running` alternate when a session budget interrupts progress on a dynamic workflow run in Claude Managed Agents (beta). The budget is a spend cap set when the session is created, and it includes runs. Reaching it pauses the run, which the idle event reports. Raising or removing the budget resumes the run, and each resume after a budget pause sends the running event again. One run can therefore emit `workflow_run.status_running` several times over its life.